Camille manages email marketing from an office in Lyon and thinks most naturally in French. She has the Adobe plugin for Claude available and is about to type her first question about customer experience data. Should she write it in French, or switch to English?

English is the supported choice. The Claude marketplace listing for Adobe CX Enterprise Coworker includes a language note: "AI Assistant is currently supported in English only. Non-English inputs may produce inconsistent or erroneous results." The warning concerns what the user types, so a prompt in French carries a stated risk of answers that are inconsistent or wrong. Camille should therefore write her requests in English. The word "currently" marks English-only support as the state of things at the time of the listing.